**Our batch run takes about six hours. Will a single access token from a Claude billing connection carry it through?**

No. With Claude Platform OAuth (beta, possibly unsuitable for production), the access token of a `billing:attribution` connection lasts up to 1 hour. The response's `expires_in` gives the seconds left and never exceeds `3600`. A six-hour run needs refreshes, which require a refresh token, and you get one only if the customer approved `offline_access`.

Two other fields come back on both the code exchange and a refresh. `token_type` is `Bearer`, and `scope` always reads `workspace:inference`, whichever scope your app requested, so don't treat that value as a mismatch.